Ben, a site reliability engineer, switches between several terminals during a day and wants to lay out a Claude Code request as a numbered list. So far he has crammed all the steps onto a single line.

Claude Code offers two ways to start a new line that don't depend on the terminal. Typing `\` and then pressing `Enter` works in all terminals. `Ctrl+J` also works in any terminal and needs no configuration. Either lets Ben write step one, break the line, and go on to step two.

On his Mac there is a third option, `Option+Enter`, but it works only after he enables Option as Meta in the terminal. When the multiline text already exists, such as a code block or an excerpt from a log, he needs no shortcut and can paste it directly into the prompt.